**`ENABLE_SUBAGENTS` (Stage 2 of the guided demo)**

`ENABLE_SUBAGENTS` is the Stage 2 switch in the guided demo of Anthropic's Agent SDK workshop (`anthropics/agent-sdk-workshop`). Turning on this boolean in `config.py` makes the agent delegate to specialists, known as sub-agents. Those sub-agents are specified in the Python file `subagents.py` as `AgentDefinition` specs. The learner peeks at `subagents.py` during this stage and leaves it unedited, since `config.py` is the only file to change.